**The tool parameter that the MCP Python SDK fills in for Claude**

A Python MCP tool needs something to call when it wants to report how much of its work is done, which is known as sending a progress update. The MCP Python SDK provides it through a function parameter whose value comes from the SDK itself and not from Claude. The parameter's name is up to the developer, while its type is fixed. The code below names it `context`:

```python
from mcp.server.mcpserver import Context

@mcp.tool()
async def install_on_tablets(version: str, context: Context) -> str:
    for tablet in range(1, 13):
        await install(version, tablet)
        await context.report_progress(tablet)
    return "All 12 tablets have the new version."
```

The required type is `Context`, as in `ctx: Context`.